Six Claude Code topics make up the background for one of Anthropic's workshops: CLAUDE.md, plan mode, skills, subagents, hooks and /code-review. All six are covered in Claude Code, Level 1, but attending Level 1 is not the only route, since a person may have learned them through their own use. Being comfortable with these topics is the expectation for joining Claude Code, Level 2.